`built_in` is part of the MCP server details that Claude Code passes to hooks, and it was added in Claude Code 2.1.337. Claude Desktop sets `built_in` on its own servers. Some of those Claude Desktop servers run commands or control the computer, so a server carrying the value may be one with that reach. Claude Code is Anthropic's agentic coding tool.